**Asking a RAG agent a question in ordinary words**

A developer who has wrapped document indexes as retrieval tools needs a way to put a question to the agent that holds them. In the Claude Cookbook's LlamaIndex ReAct agent notebook (March 2, 2024; Python; Claude Opus 5.5, `claude-opus-5-5`), the question is written as an ordinary sentence and passed as a string. The receiving `agent` is a `ReActAgent`, which reasons and calls tools, created over QueryEngine tools for the Uber and Lyft 10-K filings. The method that takes the string is `agent.chat()`:

```python
response = agent.chat("What was Lyft's revenue growth in 2021?")
```